**Read-only mode blocks most manual Claude Tag edits, not every one**

Claude Tag read-only mode is the tool for limiting hand-made changes to Claude's Slack settings. It matters because a value written with the Claude Tag API (a beta for Claude Enterprise organizations) isn't locked: a person who later edits that same setting in claude.ai or Slack replaces it. Read-only mode stops most such edits. Some manual changes remain possible even with it, so it doesn't guarantee that an API-written value stays in place.